An infrastructure lead at a game studio supports a Claude-based tool that summarizes bug reports. He is looking at AWS CloudTrail entries where Anthropic took on the studio's IAM roles, and he has been guessing each session's purpose from its timestamp.

The guessing is unnecessary. The studio's Amazon S3 bucket is customer-owned storage for Enterprise Frontier Safeguards, a beta offering on Claude Platform. Whenever Anthropic assumes one of the bucket's roles, the CloudTrail record includes a source identity, a value that names the kind of work being done. Each later call made in that session carries the same source identity.

He opens CloudTrail **Event history** in `us-east-2`, selects a record of a role being assumed, and reads its source identity. To connect a later recorded call with its type of work, he reads the same value on that call.